The `--base-url` flag on `ant auth login` does not update a profile that already exists, because an `ant` CLI profile keeps the base URL of its first login. After an `org:admin` login into an existing `admin` profile, made so that Anthropic's beta Terraform provider can manage organization resources on the Claude API, set the URL explicitly:

```sh
ant auth login --profile admin --scope org:admin --base-url https://api.anthropic.com
ant profile set base_url https://api.anthropic.com --profile admin
```